**`/api/v2/services/definitions` (Datadog API)**

`GET/POST /api/v2/services/definitions` is the endpoint for Datadog Service Catalog definitions. A definition covers a service's owner, team, links and contacts. GET reads definitions and POST writes them, and the endpoint takes a `schema_version` parameter. The datadog-api skill in Anthropic's claude-tag-plugins repository lists it among the APM / Traces endpoints in its reference, next to the span search and span aggregation calls.